# Gateways in Claude Code: the basic architecture

In Claude Code, a gateway is a proxy that an organization operates between the Claude Code client and a model provider. Developers log in to the gateway and do not hold provider credentials themselves. Because model requests pass through this one point, authentication, usage tracking, budgets and audit logging are all handled in a place that the organization controls.

## The path of one request

1. Claude Code sends the model request to the gateway.
2. The gateway authenticates the developer who sent it.
3. The gateway applies the access rules and budget rules that the organization has configured.
4. The gateway forwards the request to the provider, using the organization's credential.

## Two credentials

Steps 2 and 4 rely on different credentials.

| Credential | Who has it | What it does |
|---|---|---|
| Developer credential | Each developer has their own, issued by the gateway or through a company sign-in | Authenticates the developer to the gateway and identifies them in usage tracking |
| Provider credential | The gateway | Calls the organization's provider account |

## The provider at the far end

Anthropic's API can serve as the provider, and so can a cloud provider such as Amazon Bedrock, Google Cloud's Agent Platform or Microsoft Foundry. A change of provider does not require touching developer machines when the gateway is Claude apps gateway (Anthropic's self-hosted gateway) or another gateway that exposes a single Anthropic-format endpoint. An organization with such a gateway could move from the Anthropic API to Amazon Bedrock while developers keep sending requests to the same gateway address.